`session.status_idled` is not a complete signal for pending tool calls in Claude Managed Agents. This beta webhook fires when the agent awaits input, for example a tool permission approval or a new user message. An async tool call is different: it can wait for your answer while the session's status remains `running`, and the webhook might not fire for it. Answer async tool calls as they arrive on the session's event stream.